When many legal summaries need to share one pattern and be split into parts by a program, the prompt can ask Claude to wrap every section in its own tags. Post-processing then extracts each piece separately, for instance the text between `<parties involved>` and `</parties involved>` in a sublease summary. Anthropic's legal summarization example applies this XML tag technique with Claude Opus 5.6, and developers can adjust the structure for their own use case.